**Q: Some of our calls through Claude Models on Google Cloud (Anthropic managed) omit `inference_geo`. Can an admin force those to the US at the workspace level?**

No. On that platform, every workspace allows all inference geos and has `"global"` as its default, and the Claude Console displays both settings as read-only. Workspace geo, the setting for storage at rest and endpoint processing, is not configurable either.

A call that omits the parameter may therefore run in any available geography. US-only inference requires `inference_geo: "us"` on each request, with a Claude 4.6 or later model. If the calls share a helper function, adding the parameter there covers all of them, and the `inference_geo` field in the response's `usage` object shows where each one ran.